**Forecast text built from National Weather Service periods**

A forecast made of blocks separated by `---` lines, each headed by a period name and followed by Temperature, Wind and Forecast lines, is assembled from five JSON fields: `name`, `temperature`, `windSpeed`, `windDirection` and `detailedForecast`. Only `temperature` is read with `GetInt32()` and given a °F suffix; the rest use `GetString()`. All blocks are merged into one string with the separator `"\n---\n"`. The code responsible is the `GetForecast` tool in the Model Context Protocol (MCP) tutorial's C# weather server, where the temperature line of the template reads:

```csharp
Temperature: {period.GetProperty("temperature").GetInt32()}°F
```